AdWhispr Ads, a plugin for Claude, includes research features built on public advertising data. It ingests the entire public ad library of any brand from two platforms, Meta and TikTok. The plugin's marketplace listing also says it finds verified competitors, described there as competitors that are actually running ads in the user's niche right now.